**Q: A coworker said I can't draft an RFC in Claude Cowork until our admin approves some plugin. Is that right? I've been waiting a week.**

You don't have to wait. Your coworker probably means the Engineering plugin and its /system-design skill, which designs systems, services and architectures. That skill is a handy starting point because it comes already structured to fill an RFC template and to look up prior art across your wiki. If an admin manages plugins for you and the Engineering plugin isn't available yet, skip it. A plain prompt in Claude Cowork works without the plugin: ask Claude to write the design doc, look up prior art and architecture constraints, and draft the proposal in your RFC template.